After a car-rental company split its damage-report summarizer by region, the identity tokens began naming their recipient as `claude-prod-eu`. The Claude Platform configuration still expects `claude-prod`. The team assumed that the longer name would pass because it begins with the shorter one, yet sign-ins fail with `Authentication failed`.

The recipient is the JWT's `aud` claim, and Workload Identity Federation (WIF) checks it when exchanging the JWT for a short-lived Anthropic token. The claim must contain the federation rule's `audience` value as an exact match, so a shared beginning does not count. When `aud` is an array, one element has to match exactly. For a rule whose `audience` is `claude-prod`, `["metrics", "claude-prod"]` passes and `["metrics", "claude-prod-eu"]` fails.

The team can decode the JWT, read `aud`, and make either the token or the rule carry the identical value.